**Tool reference for the NumbersGame Ramp plugin**

The Claude marketplace listing for NumbersGame Ramp, a plugin that lets accounting firms read clients' Ramp data in Claude, names 16 tools. They are grouped here by the wording of their names.

| Group | Tools |
|---|---|
| Businesses and entities | `list_ramp_businesses`, `list_ramp_entities` |
| Unsynced bills | `ramp_find_unsynced_bills`, `ramp_explain_unsynced` |
| Problems and totals | `ramp_find_problems`, `ramp_spend_summary` |
| Search | `ramp_search_bills`, `ramp_search_transactions`, `ramp_search_reimbursements`, `ramp_search_vendors` |
| Get | `ramp_get_bill`, `ramp_get_bill_approvals`, `ramp_get_vendor` |
| List | `ramp_list_gl_accounts`, `ramp_list_accounting_fields`, `ramp_list_vendor_credits` |

The last three rows hold the ten search and lookup tools. Their names follow the detail work that the listing describes: a user can search bills, card transactions, reimbursements and vendors, open a bill along with its approval chain, and list accounting fields and GL accounts, where GL stands for general ledger.

Summary questions work at a different level from these record lookups. Asked "Where did the money go?", the plugin gives exact spend totals, which can be broken down in five ways: by department, merchant, person, GL account or month. According to the listing, these totals never mix currencies.